The `build-mcp-server` skill, in the mcp-server-dev plugin of anthropics/claude-plugins-official, devotes Phase 3 to picking a tool-design pattern for a Model Context Protocol (MCP) server. It opens that phase by noting that every MCP server exposes tools and that how a developer carves them "matters more than most people expect". The reason it gives is that tool schemas land directly in Claude's context window.